**Q: I've shipped native mobile code for years. What actually sits between my React components and Zoom's native SDKs in the React Native Meeting SDK integration?**

Three layers sit in between, as described by the Zoom plugin for Claude (partner-built, in the anthropics/knowledge-work-plugins repository):

```text
React UI -> ZoomSDKProvider -> JS Wrapper (ZoomSDK.ts)
       -> Native Bridge (RNZoomSDK)
       -> iOS MobileRTC / Android ZoomSDK
```

The React UI is at the top. Under it is `ZoomSDKProvider`, which the app wraps around its tree at bootstrap. Below the provider is the JavaScript wrapper, `ZoomSDK.ts`, and below that is the native bridge, named `RNZoomSDK`. The bridge leads to the platform SDK, which is MobileRTC on iOS and ZoomSDK on Android.